**Manual mode (Claude Code)**

Manual mode is one of Claude Code's permission modes, the settings that decide how much oversight you keep while Claude works. In Manual mode, Claude asks for permission each time it wants to edit a file and each time it wants to run a command. It suits a user who wants to stay in the loop at every step. Press Shift + Tab to cycle through the modes and reach it.